# Briefing: what parallel agents can damage in a Claude Code migration

The Claude Code Migration Kit runs language migrations by fanning work out to many Claude Code agents at once. Its `templates/settings.README.md` identifies several things that such agents can harm and names a control for each.

**Each other's work.** A single `git reset` or `git checkout` in a shared worktree wipes out what every other agent there has in flight: fifteen agents' work when sixteen share it. The kit's `settings.json` denies mutating git commands, while `git status`, `git diff` and `git log` stay open because reviewers draw evidence from them.

**Uncommitted translations.** Until the batch commit, translated files are untracked. `git clean` is for that reason the most destructive single command for a fan-out, and it is denied "with special prejudice."

**The machine.** An expensive build that 64 agents each run separately overloads it. Long test commands run in parallel exhaust sockets, disk and process limits, and heavy suites may need OS-level isolation like cgroups on top of the deny rules.

**The translation itself.** This is the more important reason for banning the compiler in the translation loop. Step 3 operates under the contract "drafts don't need to compile," and the kit holds that an agent with compiler access optimizes for the compiler instead of the rulebook, plays it safe and translates less.

**The rulebook.** RULEBOOK.md deliberately has no deny rule, because permissions cannot say "read-only for loop agents, writable for the human." Instead, all kit prompts queue amendments without applying them, and review treats any in-batch diff touching RULEBOOK.md as an automatic finding.